`eager_input_streaming` may appear only on user-defined tools, meaning the tools that a developer defines in a Claude API request. A value of `true` enables fine-grained input streaming for that tool, and `false` keeps standard buffered streaming. This line, added to a user-defined tool's definition, selects the fine-grained mode:

```json
"eager_input_streaming": true
```

Anthropic-provided tools don't take the property. That covers server tools, which run on Anthropic's infrastructure (web search and code execution, for example), and client tools, which your application runs against Anthropic's schema (such as bash, memory and the text editor).